Three kinds of Claude Managed Agents workload authorization grant (beta, by request) must be turned away even when the signature is good. One is addressed to someone else: `aud` isn't exactly your authorization server's issuer URL, whether given as a string or a one-item array. Another arrives outside its window, before `nbf` or after `exp`; servers that also test the signing time, `iat`, should tolerate a few seconds of clock skew. The last is a repeat, which you detect by finding its `jti` among grants accepted earlier.